**Following One Activity Through a Window Poller**

This trace tracks a single record through a job that polls the Compliance API Activity Feed in hourly windows. Each request sets an inclusive lower bound, `created_at.gte`, and an exclusive upper bound, `created_at.lt`. The job reuses each window's `lt` as the following window's `gte`, so the windows tile with neither gaps nor overlap. The times are illustrative.

| Time (UTC) | Event |
| --- | --- |
| 10:59:40 | The activity occurs. |
| 11:00:05 | The job requests 10:00:00 to 11:00:00. The activity is not yet indexed, so the response omits it. |
| 11:00:25 | The activity becomes queryable, 45 seconds after it occurred. |
| 12:00:05 | The job requests 11:00:00 to 12:00:00. The activity's timestamp falls before the lower bound. |

Nothing failed on the platform: activities are queryable within 1 minute of occurring, and this one was. The job placed `created_at.lt` five seconds behind the clock. After `created_at.gte` advanced to 11:00:00, no subsequent window could return the record, and no error marked the loss.

Delaying the first request to 11:01:00 or later would have captured it. That minute is the documented indexing lag and should not be read as a soft recommendation.

Waiting does not close the matter entirely. Security posture activities can take longer than 1 minute, and perfect tiling still misses anything indexed after its window was closed. Two remedies exist. The noon request can start a few minutes before 11:00:00 so that it overlaps the earlier window, or a periodic reconciliation pass can query an older window again. Both return some records twice, so the job deduplicates on the activity `id`.